**Turning on cache-miss explanations for a Messages request**

Getting the Claude API to explain a prompt cache miss takes two additions to a Messages request. First, since Anthropic launched the capability in public beta on May 13, 2026, the request sends this header:

```text
cache-diagnosis-2026-04-07
```

Second, the developer passes the following on the same request:

```text
diagnostics.previous_message_id
```

The spellings differ: the header says "diagnosis" and the second name says "diagnostics". Together they enable the feature that Anthropic calls cache diagnostics.